**`MultiModalLLMCompletionProgram.from_defaults`: build and run pattern**

`MultiModalLLMCompletionProgram.from_defaults` creates the image-to-Pydantic program in the Claude Cookbook LlamaIndex multi-modal notebook (Python, published March 8, 2024). An `AnthropicMultiModal` LLM is created first, five keyword arguments go to `from_defaults`, and a call to the resulting object runs it. Here `TickerList` is the Pydantic class for the answer, `image_documents` holds the loaded image, and `prompt_template_str` is the instruction text.

```python
anthropic_mm_llm = AnthropicMultiModal(max_tokens=300)

llm_program = MultiModalLLMCompletionProgram.from_defaults(
    output_cls=TickerList,
    image_documents=image_documents,
    prompt_template_str=prompt_template_str,
    multi_modal_llm=anthropic_mm_llm,
    verbose=True,
)

response = llm_program()
```